You will not find your GitHub token in the API responses for a Claude Managed Agents (beta) session, even though you sent it when mounting a repository, because the value is not echoed back. The platform uses that token to clone the repository and to push to it. It is supplied through an optional field on the `github_repository` resource: `AuthorizationToken` in C# and Go, `authorizationToken` in Java and PHP, and `authorization_token` in Python.